A new engineer joins a company that makes a résumé-editing service on the Claude API. She is told that the company has a "zero retention" agreement with Anthropic, and she drafts an internal wiki line saying that nothing is ever stored under any circumstances.

Her line overstates it. Under a legacy zero data retention (Legacy ZDR) arrangement, Anthropic does not store customer prompts or responses at rest once the API response has been returned. There is an exception: data may be stored where needed to comply with law or to combat misuse.

An accurate wiki entry names what is covered (prompts and responses), the timing (after the response is returned), and that exception. Anthropic's zero data retention article on privacy.claude.com describes what is still retained under a ZDR agreement, and the feature eligibility table shows which Claude API features Legacy ZDR covers.